Only test users can sign in through a newly created sign-in app, because every new app for the signing in with Claude beta begins in testing. A developer whose product already uses a sign-in app opens that app instead of creating another. In either case, the app then has to be set up for the MCP connector. This first setup step starts in the Claude Console under **OAuth apps**.